**The button shows an unexpected label**

A developer building a podcast show-notes generator was told by a colleague that Claude was ready on their Google Cloud project. On the Claude page in the Google Cloud console, he expects a button reading "Open Claude Console". The one he sees reads "Finish Setup", and he wonders whether the colleague's work was lost.

In Claude Models on Google Cloud (Anthropic managed), the Anthropic-run Claude API, that label has a specific meaning. The Anthropic organization already exists, but its setup is incomplete. An administrator has to finish the organization details form. During setup, the details asked for are the organization's name, entity type, country and intended use.

He should pass this to an administrator. The button changes to **Open Claude Console** when the organization is active.